If every member of a Claude Enterprise organization on usage-based billing loses access at once because of spend, the control involved is the one that caps the whole organization. Warnings come first, at the 75% and 90% marks. Access returns in one of two ways: an Owner or Primary Owner increases the cap, or a new billing period starts. This company-wide ceiling is called the organization spend limit. Like other spend limits, it may be exceeded slightly before the pause takes effect.